Each piece of a demo passes its own checks, but a QA analyst has seen parts that work alone fail once they are connected. He asks whether anything exercises the whole flow, including a very long conversation.

The Browser Use Demo in Anthropic's claude-quickstarts repository answers with `test_integration.py`, its file of end-to-end integration tests. The test README lists what it covers: the complete message rendering pipeline, state initialization and persistence, and event loop management with async operations. It also checks error propagation across components, which speaks to his worry about connected parts, and the full user interaction workflow. For scale, it tests performance with large datasets of 1000+ messages and handles deeply nested content structures.

The README's marker filter runs only the integration tests:

```bash
pytest -m integration
```